**Timeline: the life of an automatic raise on a Claude Enterprise spend limit**

In the Claude platform's Spend Limits API, a spend limit (a `SpendLimit` object) caps metered spend for one scope and period. Its read-only `auto_raise` field reports an automatic raise on the limit. Only a Claude Enterprise member's per-user limit can have one.

**No raise yet.** While the limit has no automatic raise, `auto_raise` is `null`.

**The raise is set.** When the member's spend-limit increase request is approved automatically, the raise is placed on the per-user limit, and `auto_raise` holds a `SpendLimitAutoRaise` object.

**Before the revert.** Writes to the limit during this time have different effects depending on the amount. Setting a different amount, through the Spend Limits API or in claude.ai, ends the raise for good. The `auto_raise` field turns `null` and the limit is not reverted, even if a later write sets the raised amount again. Setting the same amount leaves the raise in place, and the limit still reverts.

**After `expires_at`.** Unless a different amount was set first, Anthropic reverts the limit some time after the raise's `expires_at`. The type `SpendLimitAutoRaiseRevertsTo` describes which of two things the revert does. With `SpendLimitAutoRaiseRevertsToAmount`, the member's earlier per-user amount is restored. With `SpendLimitAutoRaiseRevertsToInherited`, the limit is removed so that an inherited one applies again.

**A later period.** An automatic approval in a later period can start a new raise on the same limit.